**Three supervision styles compared: how `/legal-clinic:draft` routes a draft**

In Anthropic's claude-for-legal repository, the `/legal-clinic:draft` skill writes first drafts for law school clinic students and then routes each one according to the clinic's supervision style. The style is read from the `## Supervision style` section of `~/.claude/plugins/config/claude-for-legal/legal-clinic/CLAUDE.md`.

| Style | What happens to the draft |
|---|---|
| Formal queue | It goes to the queue, and the student sees "queued for [Professor]". |
| Configurable flags | If the document type is a flag trigger, as court filings usually are, the output includes "CHECK WITH [PROFESSOR] BEFORE FILING". |
| Lighter-touch | It carries the standard safeguard label with no additional gate, but court filings still go to the professor before filing, under the clinic's existing supervision structure. |

Several things stay the same across all three rows. The skill classes filing with a court or agency as a consequential action, and court filings always route through supervision first, regardless of the style chosen. The supervision workflow is the gate, and it is reinforced by the Part 0 role check, which confirms that a licensed supervising attorney owns the clinic setup.

The output also opens with the same header: "AI-ASSISTED DRAFT — REQUIRES STUDENT ANALYSIS AND ATTORNEY REVIEW". That header calls the draft a starting point rather than final work product and requires every [VERIFY] and [FACT NEEDED] flag to be resolved before filing. It is to be stripped only after a licensed supervising attorney has reviewed, edited and signed off. The output gives the reason: filing the draft with a court or agency, or sending it to a client or opposing party, has legal consequences for the client.